**Our queue worker stays up for days. If Workload Identity Federation tokens for the Claude API are short-lived, won't its calls start failing once the first token runs out?**

The Anthropic SDK takes care of renewal. With Workload Identity Federation, a JWT from your identity provider is exchanged for a short-lived Anthropic access token. The SDK attaches that access token to every request, and before it expires the SDK runs the exchange again to get a fresh one. In your worker, you construct the client without an API key and call the Claude API the way you normally would. Check that `ANTHROPIC_API_KEY` is unset where the worker runs, because a leftover key ranks above the federation environment variables and silently overrides federation.